Pydantic `BaseModel` classes can be nested to define a schema for structured outputs, the Claude API feature that makes a response follow a JSON schema. In the Anthropic Python SDK example below, `Invoice` has three string fields, one float field and a list field. The list, `line_items`, holds `LineItem` entries, each with a string description and two floats. The outer class, `Invoice`, is the one passed as `output_format` to `client.messages.parse()`.

```python
from pydantic import BaseModel


class LineItem(BaseModel):
    description: str
    quantity: float
    unit_price: float


class Invoice(BaseModel):
    invoice_number: str
    date: str
    total_amount: float
    line_items: list[LineItem]
    customer_name: str
```